**Before I spend an afternoon on this: will Claude Haiku 4.5 calls and our Managed Agents sessions both show up in OpenTelemetry traces, or do I need a newer model?**

Both are covered, and the model doesn't matter. Claude Platform's OpenTelemetry API tracing, where the API itself emits spans for the model requests and tool uses that it runs, works with every model, including `claude-haiku-4-5-20251001`. Two APIs have the status Available: the Messages API and Managed Agents.

You can use the feature on three platforms: the Claude API, Claude Platform on AWS, and Claude Models on Google Cloud (Anthropic managed). To receive the spans, add a destination, which tells the API your observability platform's OTLP endpoint and how to authenticate with it.